# Troubleshooting: a previewed page in Code is missing scripts, fonts, or data

**Applies to:** Claude Desktop on third-party (3P), in Code sessions that run on the device.

**Symptom:** A page in the preview pane, such as one served by a local development server, loads without some of its scripts, fonts, images, frames, or data.

**Cause:** Claude Desktop itself checks the requests of previewed pages against the egress allowlist, `allowedEgressHosts`. A request for one of those resources is blocked when it goes to a host that is neither `localhost` nor on the list. Turning the built-in browser off doesn't stop the check.

**Check the version:**

- Before Claude Desktop 6.6395.0, the list covered previewed pages only while the built-in browser was on.
- In Claude Desktop 20.12914.0 or later, the sites in `builtinBrowserAllowedDomains` are also available to previewed pages when the built-in browser is on with the `block` policy.

**Fix:** Put the missing host in `allowedEgressHosts`. In the in-app configuration window, go to **Capabilities**, edit **Allowed egress hosts**, click **Apply Changes**, and then click **Save & Restart**. The new entry also lets the agent's shell reach that host.

**Opposite symptom:** A previewed page reaches a host that you didn't list. Check first whether the key is unset (**Not set** in the window, selectable once the list is empty) or contains `*`, because in both cases the preview pane has no limit. With a specific list in place, some connections opened by the page's scripts still go unchecked. Enforce the limit at your firewall or proxy.